**Q: TaxAct plugin for Claude: just a refund calculator, one tool, right?**

No. The TaxAct plugin's listing in the Claude marketplace names eight tools, which are the individual actions the plugin makes available once it is added to Claude. They are:

- `compare_filing_costs`
- `estimate_taxes`
- `connect_with_expert`
- `tax_document_checklist`
- `ask_tax_question`
- `find_interview_topic`
- `tax_deadlines`
- `explain_tax_document`

Tax estimation, through `estimate_taxes`, is one entry of the eight. The listing's own summary of the TaxAct plugin is also wider than refunds, saying that it lets users compare filing costs, estimate their refund, and check what documents they need. The listing gives the eight tools by name only, without a separate description for each.